**Q: Wouldn't it be simplest for the MCP server to include its public key in the verification challenge, so my gateway can save it and check later signatures?**

That approach is ruled out. Under the MCP Events extension (SEP-3415, created 2026-10-05, Final), the public key for the optional `v1a,` ed25519 webhook signature MUST be discovered from an origin the client already authenticates. It never comes from the challenge or delivery body, because an attacker controls those, and accepting a key from them would amount to trust-on-first-use.

The key is published on the server's Server Card, and your gateway fetches that card from the same origin it connects to for MCP. The gateway MUST NOT use keys from a card hosted on another origin or reached through a cross-origin redirect, as the Server Card specification requires for security-relevant extension information.